Failing endpoints and missing callbacks are the two symptoms to expect when a Zoom Team Chat standup bot built on Rivet is misconfigured. Endpoint failures can come from misaligned scopes. Callbacks that never arrive can come from a wrong port in the Marketplace event subscription. Both causes are named as risks of the standup bot scenario in the rivet-sdk skill, part of the Zoom plugin in the anthropics/knowledge-work-plugins repository.